**401 and 403 from `sessions.events.send` (Managed Agents, Python)**

401 and 403 are the statuses that the Python reference tool loop for Claude Managed Agents (beta) treats as fatal when sending an event: it re-raises the `APIError`. The remaining statuses under 500, apart from the retried 408, 409 and 429, are refusals that another attempt cannot change. An archived session is one cause. The loop, written for Python 3.11+ and `anthropic` 2.19.0+, prints these and discards the event.

```python
if status in (401, 403):
    raise
if status < 500 and status not in (408, 409, 429):
    print(f"Send refused, so dropping it: {error}")
    return
```